After a coach stops the nutrition helper in a marathon-training planner, the whole plan seems frozen: the coordinating agent that delegated the task never picks the work back up.

Claude Managed Agents (beta, header `managed-agents-2026-04-01`) explains the silence. A child thread, where a helper agent works, normally sends the primary thread's agent a report when its turn ends. An interrupted child doesn't send that report. While the primary thread's agent waits on that child, it doesn't start another turn until something else reaches it, such as a `user.message` or another thread's report.

The planner stops the helper like this in Python:

```python
client.beta.sessions.events.send(
    session.id,
    events=[{"type": "user.interrupt", "session_thread_id": thread.id}],
)
```

If no other helper is due to report, the app should follow up with a `user.message` telling the coordinator how to continue.